To help keep the context window from being overloaded, Claude is selective about skills, its packaged folders of task instructions, scripts, and resources. Given a request, it looks over the skills available, picks the relevant ones, brings in the information required to finish the job, and follows their instructions. Many tasks gain consistency, speed, and performance from skills. The name for this loading approach is progressive disclosure.